**Q: Where should an MCPB server keep an API key?**

Declare it as a config secret by marking it `sensitive: true` in the `user_config` part of the MCPB manifest. MCPB is the bundle that packages a local stdio MCP server with its runtime. According to the security reference of the `build-mcpb` skill, in Anthropic's `mcp-server-dev` plugin, the host stores such a value in the OS keychain and delivers it to your server via an env var. Don't log it, and don't include it in tool results.

The reference also says never to store secrets in plaintext files. If the host's keychain integration isn't enough for your server, use a library yourself: `keytar` for Node or `keyring` for Python.